The personal weekly digest is the workflow built during Anthropic's webinar "Building your first workflow with Cowork." Created in Cowork through a live, hands-on build, the digest pulls together three kinds of information for the week: the user's priorities, the user's calendar, and the user's updates. Attendees build along from scratch as the presenters work.